Evals, short for evaluations, have a defined trigger in the AI-native SDLC playbook: they rerun whenever the agent's setup changes. The playbook is a Claude Academy course on bringing Claude into each stage of the software development lifecycle (SDLC), written for organizations that already use Claude Code, and explaining how this rerun works is one of its learning outcomes.